A graduate student in immunology was planning her thesis and spent her evenings copying abstracts from browser tabs into a chat with Claude. She wanted to know whether her idea had already been tried and how other labs had set up similar experiments.

Claude's PubMed connector, also called the PubMed integration, removes the copying step. It is a remote connector that links Claude directly to the PubMed database, which the U.S. National Library of Medicine maintains and which holds over 36 million citations for biomedical literature. Once it is connected, Claude can access abstracts and full papers, with full text limited to articles in PubMed Central. Claude uses them to clarify experimental approaches, identify key findings, determine novelty and applicability, and surface specific papers for deeper exploration. The student can ask, "Find literature related to a proposal or gene that I am working on."